`small-business/shared/artifact-style.md` is a file in Anthropic's small-business plugin, kept in the GitHub repository anthropics/knowledge-work-plugins. It defines "the house look," a single visual system shared across the plugin. The file instructs each skill to read it before building any HTML artifact, meaning a page that a skill produces, and forbids inventing a new palette per skill. Its aim is that every such page reads as the same product.